**Q: I assumed that downloading a file Claude generated meant passing both the chat ID and the file ID in the URL. Is that right for the Compliance API?**

No, the chat ID isn't part of the download URL. The Compliance API endpoint `GET /v1/compliance/apps/chats/generated-files/{claude_gen_file_id}/content` has a single path parameter, `claude_gen_file_id`. It is a string holding the id of the generated file, meaning a file the assistant created via tool use, and it looks like `claude_gen_file_abc123`.

The chat ID matters one step earlier. You use it to call `GET /v1/compliance/apps/chats/{claude_chat_id}/messages`, which lists each generated file's id in `chat_messages[].generated_files[].id`. Once you hold that value, it is the only thing you substitute into the download path.